**A conversation about who spent what on Claude Code**

*An engineering manager and a platform engineer, whose company has a Claude Console organization.*

**Manager:** We already pull reports from the legacy Usage and Cost API. Can it tell me what each developer spent on Claude Code?

**Engineer:** For that I would call a different API, the Usage and Cost Analytics API, which is in beta. Its cost endpoint takes `products[]=claude_code&group_by[]=actor`. The first parameter narrows the report to Claude Code, and the second breaks it down per user.

**Manager:** Some of our budgets follow API keys, not people.

**Engineer:** Then `api_key_id` replaces `actor` as the grouping, and the result is cost per key.

**Manager:** I also want more than a dollar figure.

**Engineer:** The Claude Code Analytics API covers that. It provides productivity metrics for each user along with per-user costs, though those costs are estimates.

**Manager:** What is our existing integration still good for?

**Engineer:** Chargebacks by workspace, alerts on spending thresholds, daily token trends, measuring and optimizing prompt caching, and CSV reports for finance. The Claude Cookbook at platform.claude.com/cookbook has detailed implementations. The beta API simply offers more grouping and filtering dimensions, and it is the recommended choice for new integrations.

**Manager:** Last month's legacy reports had rows with blanks in them. Are those errors?

**Engineer:** They carry meaning. A `null` in `workspace_id` marks the default workspace, for both usage and costs. A `null` in `api_key_id` appears for usage from playground in the Claude Console, or the legacy Anthropic Workbench before it. That usage has no associated key, so grouping by key still leaves it `null`.